**I just joined an in-house team that uses the legal plugin from anthropics/knowledge-work-plugins, and people keep mentioning `/brief`. When would I reach for it?**

Anthropic's `/brief` skill describes three situations it is meant for. The first is the start of your day, when you want a scan of legal-relevant items across email, calendar and contracts. The second is research on a specific legal question across your internal sources. The third is a developing situation that needs rapid context, with a data breach, a litigation threat and a regulatory inquiry given as examples. These correspond to the skill's daily, topic and incident modes. In every case the briefing is not legal advice and should be reviewed by qualified legal professionals before you rely on it.